Two kinds of logs can be retrieved for an app through the Zoom Marketplace API: API call logs and webhook logs. A developer who wants the API call logs sends `GET /marketplace/apps/{appId}/api_call_logs`, the operation named `Getapicalllogs`. For webhook logs the request is `GET /marketplace/apps/{appId}/webhook_logs`, named `getWebhookLogs`. These endpoints appear in `marketplace-apps.md`, the inventory that ships with the Zoom plugin for Claude.